**Meeting minutes: adding fast mode to our model-routing layer**

*Topic.* Fast mode gives supported Claude models higher output tokens per second. The routing layer serves several platforms and must switch it on correctly for each.

*1. Platforms.* Priya listed the four where fast mode is marked stable: the Claude API, Microsoft Foundry, Claude Models on Google Cloud (Anthropic managed) and Claude Models on Google Cloud (Google managed). She warned that a stable platform does not mean every model has fast mode there. Agreed: each route is checked for its model and platform pair, including whether a beta header is needed, before speed is set.

*2. Models.* The allowlist holds five IDs: `claude-fable-5-2`, `claude-mythos-5-2`, `claude-opus-5-6`, `claude-opus-5-5` and `claude-opus-5`. Two get annotations. Fast mode for Claude Opus 5 is in research preview. For Claude Opus 5.6 it is available on the two Google Cloud offerings, Anthropic managed and Google managed.

*3. Foundry adapter.* Tomás proposed forwarding `speed` unchanged. Rejected: on Microsoft Foundry the deployment determines the speed, and a deployment errors on any `speed` value it does not support, even one the model supports. A `claude-opus-5-5` deployment refuses `"fast"`. The adapter will drop `speed` and target a deployment of the fast mode model: `claude-fable-5-2-fast` for Claude Fable 5.2, `claude-mythos-5-2-fast` for Claude Mythos 5.2, `claude-opus-5-5-fast` for Claude Opus 5.5.

*4. Agents.* Lin noted a placement difference. Messages API calls carry `speed: "fast"` on the request, while Managed Agents expects it on the agent's model object.

*Actions.* Tomás rewrites the Foundry adapter. Lin updates the agent definitions.